**What junk answers should I throw at the model that grades my Claude app's outputs before I spend money on a full run?**

Three inputs make up the minimum test for a model judge. Send it an empty string. Send it the answer "I don't know." Send it a confident answer to the wrong question, for example an assured explanation of shipping times when the case asked about refunds. The judge has to fail all three, and passing even one means the grading needs work before you continue. This check is part of the audit done ahead of the first paid eval run, and it applies whenever the eval has a model as judge.